# Lab sheet: from an empty folder to a session ID

**Aim.** By the end of the lab you have the pieces for a client that uses async tools. Such a client starts a custom tool when the call's event arrives, talks to the agent while the tool works, and returns the result when it's ready, all within a single session.

**Status.** Async tools are a feature of Claude Managed Agents, which is in beta with the header `managed-agents-2026-04-01`. Every Python SDK call in the lab therefore starts with `client.beta`.

**Materials.** Bring the latest SDK version, an agent environment, and a credential that the SDK can locate. A CLI sign-in is one such credential.

**Step 1: the agent.** Create it with one custom tool and record the printed ID, which has the prefix `agent_`.

```python
from anthropic import Anthropic

client = Anthropic()

agent = client.beta.agents.create(
    name="Release Agent",
    model="claude-opus-5-6",
    tools=[{
        "type": "custom",
        "name": "deploy",
        "description": "Deploy a Git branch to staging",
        "input_schema": {
            "type": "object",
            "properties": {"branch": {"type": "string", "description": "Branch name"}},
            "required": ["branch"],
        },
    }],
)
print(agent.id)
```

**Step 2: the session.** Create a session for that agent with async tools turned on. Record its ID too; the prefix is `sesn_`.

**Step 3: the program.** Put the session's ID in a variable:

```python
session_id = "sesn_..."
```

From here on, `session_id` is what the program passes to `client.beta.sessions.events.stream` to read events and to `client.beta.sessions.events.send` to post them.

**Check.** If `session_id` holds a value that starts with `agent_`, you pasted the ID from step 1 where the ID from step 2 belongs.